An agency director, Fiona, worries that a review of a client's social accounts might end up altering scheduled posts. She asks what does the analysis in an Antwork audit. The Antwork plugin for Claude includes five audit agents: `antwork-cadence`, `antwork-content`, `antwork-growth`, `antwork-performance` and `antwork-voice-analyst`. The marketplace listing describes each one as a "Read-only analysis agent for the Antwork audit," which speaks to Fiona's concern, since their role is analysis. Each agent owns one dimension of the audit. In the order above, those are Cadence & Timing, Content Quality, Platform Coverage & Growth, Performance and Voice Consistency.